A product manager who writes "quick question" or "do I need legal review for" something usually needs a same-minute call on whether to go ahead. Messages phrased as "can we do X", "sanity check" or "is this a problem" fall into the same group. For these, Anthropic's anthropics/claude-for-legal repository on GitHub provides a triage tool that compares the question with the risk calibration the user has set up. That tool is the `is-this-a-problem` skill, part of the Product Counsel (product-legal) plugin.